The opening section of a preserved-thinking migration report is titled "Scope / traffic classes / platform and model / enforcement status / quality bar". Preserved thinking is the Claude API behavior, on models such as Claude Fable 5.2 and Claude Mythos 5.2, that ties each `thinking` block to the conversation and model that produced it. Its opt-in controls are available on a per-platform basis, and this section records the platform, the model and the enforcement status before any measurements appear.